Several photos can each stay within 5 MB after base64 encoding and still add up to a request that is too large, because one route to Claude caps both the single image and the whole request, with a lower total size allowed. The same route offers no way to shrink the payload by linking to hosted images or citing a Files API `file_id`, since base64 is the only accepted source type. These are the three conditions on Messages API vision through Amazon Bedrock.